When a release changes how a harness builds the first turn of a conversation, sessions already underway on the Claude API should not pick up the new form. Their replayed thinking stays valid only while the history preceding it matches, a condition enforced by the preserved-thinking prefix check. So resend the opening message as last sent. The case where a developer departs from this on purpose is relocating a file that sits in that message or in `system`, at the cost of the conversation's earlier thinking.